**Silence about volume**

Suppliers assume the worst when a quote request leaves volume blank. A buyer with a new part, or with no usage history available, does better to declare the gap: state that the part is new, that history is absent, how large the initial order is (500 in the example given), and that annual volume has not been established. That is something a supplier can quote against, says `bid-comparability.md`, a reference of the supplier-quote-request skill in the Claude for Manufacturing plugin.